Hana, a team lead, sees that a researcher's cap went up after he asked for more room. She wants to know how long the higher cap lasts and what follows.

The `auto_raise` object in a row from the Claude API's List Effective Spend Limits endpoint (`GET /v1/organizations/spend_limits/effective`, Claude Enterprise organizations only, not Claude Console organizations) answers both questions:

```json
"auto_raise": {
  "expires_at": "2019-12-27T18:11:19.117Z",
  "reverts_to": {"amount": "50000", "type": "amount"},
  "spend_limit_increase_request_id": "spend_limit_increase_request_id"
}
```

`expires_at` is an RFC 3339 datetime marking the start of the limit's next period. It can lie in the past, because the raised amount stays until Anthropic reverts it some time later. `reverts_to` either restores the earlier per-user amount (type `amount`) or removes the limit so any inherited one applies again (type `inherited`). `spend_limit_increase_request_id` identifies the automatically approved request.

`auto_raise` is `null` unless `source` is the member's own per-user limit and that limit has an automatic raise.